**Practice questions: risk detection checks and spend**

Use these questions to test your grasp of risk detection in self-hosted Claude Managed Agents, the feature whose checks review agent sessions. A first check runs once, and daily checks follow it.

**1. A session was reviewed on Monday, then changed before Tuesday's check. Is it in scope on Tuesday?**
Yes. A daily check covers changed sessions alongside new ones, counting from the last check, and Monday's check is the last check.

**2. Another session was reviewed on Monday and has not changed since. Does Tuesday's check review it again?**
No. It is neither new nor changed since the last check, and those are the sessions a daily check reviews.

**3. At what point do checks stop for cost reasons, and how is that amount measured?**
Checks stop at the daily spend limit, which is $2,000 USD. The limit is calculated at list prices.

**4. Wednesday's check is still running when an administrator opens the Risk detection page. Which cost appears?**
The cost of the last completed check. If Tuesday's check was the most recent one to finish, its cost is the one shown.

**5. Which model's rates matter when estimating the cost of reviews?**
Those of Claude Haiku 5.5, because each review calls that model through the server's inference provider, which bills for the calls. Model pricing lists the model's rates on the Claude API.